**As the engineer running our tunnel stack, what do I need from our admin to replace a leaked connect token?**

*Claude Enterprise MCP tunnel. The bad token is already revoked, and a cluster plus two hosts used it.*

You need three new tokens. The Owner creates a token under **Connect tokens** on the tunnel's page for each cluster or host that used the leaked one, and sends it to you through your secrets manager. Creating them is the Owner's job, and deploying each one is yours. Until a cluster or host gets its new token, it stays disconnected.

Also find out whether the tunnel's certificate authority (CA) was revoked. If it was, deploy the new connect tokens first and replace the revoked CA right after.